Most weeks, the shift-scheduling agent for a restaurant chain fills rosters without trouble, and two Claude models tied when the developer tested them on ordinary weeks. She picked the cheaper one. Then holiday weeks arrived, with overlapping leave requests, broken rosters, reruns and managers fixing gaps by phone.

When comparing models on Claude Platform, price the tail of the workload rather than the median: compare them on the hardest tenth of your tasks, not the typical one. The tasks that the cheaper model fails decide the bill. A failed task still bills its tokens, then the retry is billed, and then comes whatever the failure costs downstream.

She pulls the hardest tenth of past scheduling jobs, runs both models on them, and adds up failed attempts, retries and the managers' cleanup time before dividing by completed rosters.